The prefix check, which keeps Claude's replayed thinking valid only while earlier history is unchanged, forces a choice when a file others can edit is already in a running conversation's `system` or opening message. Option one: resend both as last sent and append new versions as `tool_use` / `tool_result` pairs. Thinking since their last change survives, but the old text stays where Claude reads it as an instruction. Option two: move the text and delete all earlier `thinking` and `redacted_thinking` blocks once, between tool rounds, as a recorded strip. Secrets, injected text and personal data that must be deleted get removed.